**Q: We ask Claude for the same thing over and over in our channel, and someone always has to remember to do it. Can Claude Tag handle repeats on a timetable?**

Yes, Claude Tag supports scheduling for work that repeats. Claude Academy covers it in "Put recurring work on a schedule", a lesson in the "Introduction to Claude Tag" course. It is the last of three lessons under "Shape how Claude works in your channels". Keep it apart from the lesson just before it, on proactivity: that one is about letting Claude reply without being tagged, while this one is about giving recurring work a schedule. For a request that your team keeps repeating, the scheduling lesson is the one that fits.